A developer who already calls Claude models with an `sk-ant-api03-...` key from the Claude Console's API keys page can't reuse it for the Compliance API, because that Claude API key is not accepted there. The same holds for a key made for the Claude Enterprise Analytics API. Although it comes from the claude.ai API settings page, where Compliance Access Keys are also created, an Analytics API key has no Compliance API access.